Someone who wants Claude's help across all stages of Temporal work, from writing applications and using the Temporal command-line interface to running and managing Temporal Server and working with Temporal Cloud, can find a plugin for that in the Claude marketplace. It is named Temporal, its address is claude.com/marketplace/plugins/temporal, and the marketplace entry presents it as one comprehensive skill covering the whole Temporal lifecycle.